**`installerOptions.redirectUri` and `stateStore` in Zoom Rivet OAuth**

`installerOptions.redirectUri` and `stateStore` are two Zoom Rivet settings to inspect when OAuth installation goes wrong. According to the Rivet troubleshooting guide in the partner-built Zoom plugin (Anthropic's knowledge-work-plugins repository), the symptoms are install page redirects that fail or a callback that errors. The guide says `installerOptions.redirectUri` must exactly match the OAuth redirect set in the Marketplace, and the `stateStore` value must be both configured and stable.